After a database restore, a sheet-music library holds tokens that are a week old. A pianist who logged in again with Claude on Tuesday now asks to be disconnected, and the backend revokes the refresh token from the backup. The link between her Claude account and the app stays in place.

The cause is the token's age. In signing in with Claude (a Beta Service, subject to change), a sign-in that includes the `offline_access` scope makes a sign-in connection between the person and the app. A token from before the person's latest sign-in with `offline_access` doesn't end that connection.

To end the connection along with all of its access and refresh tokens, put one of these in the revocation request's `token` field: the newest refresh token, or the access token that came with it. Each refresh also replaces the refresh token, so save the new one every time.